`build-model` is a skill in the Daloopa plugin for Claude, a set of financial analysis skills listed in the Claude marketplace. The listing describes its job in one line: "Build a multi-tab Excel financial model." Its output is therefore a financial model in Excel that is laid out across more than one tab. It is the first of the six skills that the plugin's page names.